Claude Team plan customers' data stays private, according to Anthropic. In its January 28, 2026 update to the plan, the company said that it does not train Claude on those customers' content by default. The qualifier "by default" is part of the commitment as Anthropic worded it, so the statement describes the plan's default handling of customer content.